The commit question in `/claude-api build-eval` is backed by real counts of files and bytes. The workflow counts `.claude/hillclimb/<flow>/` twice, once including `traces/` (the transcripts) and once excluding it. It also counts the runner and the input files wherever they live, since those may sit outside that directory. The totals appear in the options: "N files, ~X MB" for committing the eval, and "M files, ~Y MB" for committing it with transcripts.